**Design note: one image format for a service deployed on several platforms**

*Goal.* A chart-description service uses Claude vision, the stable feature for sending images to Claude, and must build its message content the same way wherever it is deployed.

*Options.* The Claude API accepts an `image` content block whose `source` is one of three types: `"base64"` (the encoded image embedded in the request body), `"url"` (a reference to an image hosted online) or `"file"` (a `file_id` returned by the Files API).

*Platform constraints.* Vision is stable on all seven platforms below.

| Platform | Restriction noted for vision |
|---|---|
| Claude API | None |
| Claude Platform on AWS | None |
| Microsoft Foundry | None |
| Claude Models on Google Cloud (Anthropic managed) | None |
| Claude Models on Google Cloud (Google managed) | Base64 only; request size limit below the Claude API's |
| Amazon Bedrock | Base64 only; 5 MB per image (base64-encoded); lower total request size |
| Amazon Bedrock (bedrock-runtime) | Base64 only; 5 MB per image (base64-encoded); lower total request size |

*Decision.* The service uses base64, because URL and `file_id` sources would rule out three of the seven targets. A base64 source needs two fields besides `type`: `media_type` and `data`, which holds the encoded string. On the Claude API, the call with the Anthropic Python SDK looks like this, where `image_data` is the encoded PNG:

```python
client = anthropic.Anthropic()
message = client.messages.create(
    model="claude-opus-5-6",
    max_tokens=1024,
    messages=[{"role": "user", "content": [
        {"type": "image", "source": {
            "type": "base64",
            "media_type": "image/png",
            "data": image_data,
        }},
        {"type": "text", "text": "Describe this image."},
    ]}],
)
```

*Consequences.* Both Bedrock deployments need a size check, and the check must measure the base64-encoded image against 5 MB. The two Bedrock deployments and the Google-managed one also need attention to the size of the whole request.